PicPay's plugin on the Claude marketplace lists five card tools, all sharing the prefix `cards_`:

```
cards_list
cards_invoices_list
cards_invoice_get
cards_invoice_summary_get
cards_invoice_transactions_list
```

One name, `cards_list`, refers to the cards themselves, while the other four refer to card invoices. These five make up part of the 17 tools shown on the PicPay listing at claude.com/marketplace/plugins/picpay.